**"One level deep": good and bad link structures**

"One level deep" describes how far an Agent Skill's reference files should sit from `SKILL.md`, the Skill's main file: each one should be linked from it directly, so that Claude reads complete files when they are needed.

This chain is too deep:

```markdown
# SKILL.md
See [advanced.md](advanced.md)...

# advanced.md
See [details.md](details.md)...

# details.md
Here's the actual information...
```

This version is correct:

```markdown
# SKILL.md

**Basic usage**: [instructions in SKILL.md]
**Advanced features**: See [advanced.md](advanced.md)
**API reference**: See [reference.md](reference.md)
**Examples**: See [examples.md](examples.md)
```